**Keep awake**, **Sharing files open in other apps**, and **Screenshots of the screen and other apps** are three Claude for Government settings that release 2026.12.04.1 added under **Config > Product availability**, all on by default. Turning off **Keep awake** stops Claude Desktop 2.7032.0 or later from keeping computers awake. Turning off the other two stops Claude Desktop 3.6556.1 or later from offering other apps' files and screenshots in Quick Entry, the message box that opens over other apps on Mac.